An online course company audits hundreds of lesson files with an unattended job built on the Claude Agent SDK. Before pointing it at Claude Opus 5, which delegates to subagents (helper agents) more readily than prior models, the team wants hard limits that do not depend on prompt wording.

Harnesses built on Claude Code or the Claude Agent SDK have deterministic caps for subagent depth, concurrency, and spend:

- `CLAUDE_CODE_MAX_SUBAGENT_SPAWN_DEPTH`, an environment variable for depth
- `CLAUDE_CODE_MAX_CONCURRENT_SUBAGENTS`, an environment variable for concurrency
- `max_budget_usd`, an SDK option for spend, spelled `maxBudgetUsd` in TypeScript

Older versions of Claude Code do not have these caps. The team should update Claude Code, and any SDK version pinned in the project, before switching the job to Claude Opus 5.